`f.filename` and `f.id` sit side by side on each entry from `client.files.list()` in the Claude API TypeScript SDK, which makes a listing the way to recover a Files API ID that wasn't recorded. Match on the name, then read the ID. That string is the argument that `client.files.retrieveMetadata`, `client.files.download` and `client.files.delete` accept.

```typescript
for await (const f of client.files.list()) {
  if (f.filename === "report.pdf") {
    console.log(f.id);
  }
}
```

These calls use `client.files` with no beta header on SDK 0.119.0 or later.